**`stop_reason: "stop_sequence"` and the `stop_sequence` field**

`stop_sequence` names both a `stop_reason` value and a response field in the beta Claude Messages API. As a `stop_reason`, it means the model generated one of the custom `stop_sequences` supplied in the request. As a field, `stop_sequence` has the type string or null, and it is a non-null string identifying the custom sequence that was generated whenever one of them was.